**Q: Each person in our app connects their own Slack account. How would a Claude Managed Agents vault map onto that? Is there a pattern to copy in Java?**

Anthropic's Java SDK example models a vault, the beta store for MCP server credentials, around a single end user. The vault's display name is "Alice". Her ID in the developer's own system is recorded as the metadata entry `external_user_id` with the value `usr_abc123`. Inside the vault is one OAuth credential labeled "Alice's Slack".

```java
var vault = client.beta().vaults().create(VaultCreateParams.builder()
    .displayName("Alice")
    .metadata(VaultCreateParams.Metadata.builder()
        .putAdditionalProperty("external_user_id", JsonValue.from("usr_abc123"))
        .build())
    .build());
```

Her Slack tokens are then added with `client.beta().vaults().credentials().create(vault.id(), ...)`, using `.displayName("Alice's Slack")` on the credential. To follow the pattern, substitute each user's name, your ID for that user and their tokens.